Blocking incoming calls on Zoom Phone can be done for one extension with Add an extension's inbound block rule, for every extension with Mark a phone number as blocked for all extensions, or through an account's inbound block rules, which have add, update, list and delete APIs. Update a blocked list and List an account's inbound blocked statistics belong to the same area. The partner-built Zoom plugin in Anthropic's knowledge-work-plugins repository associates these APIs with `phone:master`, Zoom's classic OAuth scope for sub accounts' phone information.